**Q: With the Zoom Meeting SDK for Windows, I take it I should confirm the user is allowed to ask AI Companion something before sending the question. Correct?**

Yes. After AI Query (AI Companion's Q&A about meeting content) has started, `onQueryStateStarted` passes an `IMeetingSendQueryHandler`, and the first step is to call its `CanSendQuery()`. If that returns true, pass the question to `SendQueryQuestion()` as a wide string. If it returns false, the app needs to request the privilege with `RequestSendQueryPrivilege()`.

```cpp
if (pHandler->CanSendQuery()) {
    pHandler->SendQueryQuestion(L"What were the main action items?");
} else {
    pHandler->RequestSendQueryPrivilege();
}
```

In this snippet `pHandler` is the `IMeetingSendQueryHandler*`, already checked for null, and the `L` prefix marks the literal as a wide string.